Data handling for Claude Managed Agents (beta) comes down to two statuses, and both read "Not eligible": one for HIPAA and one for zero data retention (ZDR). Permission policies, the settings that control which tool calls can run, fall under both. The HIPAA status applies to all Managed Agents sub-features, with no exception. The ZDR status has exactly one exception, which is self-hosted Managed Agents under Legacy ZDR.